A mistyped domain in a Claude Enterprise MCP tunnel install can end up stored, because the component that records it can't check it. That component is setup, which saves both the tunnel domain and the tunnel ID during its first run. For this reason, an administrator fixes a wrong stored domain or ID through an ordered procedure, in which deploying the corrected value comes after editing it and after obtaining any credentials the correct tunnel requires.